Before a launch, the infrastructure lead at a solar installation company is writing a checklist. The quoting agent's sandboxes will call outside services through a proxy, and she wants to know which files and addresses to prepare first.

That proxy is the egress gateway of self-hosted Claude Managed Agents. It has three required settings, none of which has a default:

| Setting | Value |
| --- | --- |
| `egress.gateway_key_file` | Path of a file with the key that the gateway presents to the server |
| `egress.ca_cert_file` | Path of the PEM certificate of the gateway's certificate authority |
| `egress.gateway_proxy_address` | The `host:port` at which sandboxes reach the gateway's proxy port |

The proxy address differs from `egress.gateway_listen`, which is the server's own listener for the gateway. All three required settings go together with `egress.gateway_enabled: true`, since the server doesn't start if they are set without it.